**Q: I'm considering moving a recurring job to a Claude Code cloud scheduled task. Will it still see the files on my laptop, and what else changes?**

It won't see them. A cloud scheduled task works from a fresh clone and has no access to local files.

In exchange, it runs in the cloud, Anthropic-managed by default, so your machine doesn't need to be on and no session needs to be open. The task also persists across restarts.

Three other settings are worth checking before you move the job:

- **MCP servers**: the task uses connectors configured per task.
- **Permission prompts**: auto mode applies by default.
- **Minimum interval**: 1 hour, so the job can't be scheduled more often than hourly.